**Why no container logs reached CloudWatch after the IAM fix**

CloudWatch kept receiving no container logs from the long-horizon coding agent demo even once the IAM permissions had been corrected, and the drop was silent. Routing in the ADOT sidecar depends on the `x-aws-log-group` header, and the Makefile's OTEL settings pointed it at `/aws/bedrock-agentcore/runtimes/<RUNTIME_ID>`, where `<RUNTIME_ID>` is the AgentCore runtime's ID. The group that AWS Bedrock AgentCore really creates carries a suffix: `/aws/bedrock-agentcore/runtimes/<RUNTIME_ID>-DEFAULT`. This missing `-DEFAULT` suffix is item 15 of LEARNINGS.md in anthropics/riv2025-long-horizon-coding-agent-demo, the now archived repository made for the AWS re:Invent 2025 demo.